**Signing in without typing a code**

Employees at a logistics company complain that signing in to Claude Desktop means copying a code into a Microsoft web page. Their administrator runs a third-party (3P) deployment on Azure AI Foundry and wants a normal browser login instead.

Claude Desktop v1.19367.0 (2026-07-07) added `inferenceFoundryAuthFlow` for 3P deployments. It chooses how interactive Microsoft Entra ID sign-in for Azure AI Foundry runs, and it arrived with two values. `device-code` is the default and shows a code to enter at `microsoft.com/devicelogin`. `browser` opens the system browser for an authorization-code (PKCE) sign-in. The employees are seeing the default, so the administrator sets `inferenceFoundryAuthFlow` to `browser`.

A third value, `broker`, followed in v1.24012.0 (2026-07-21) for Windows and macOS only. It signs in through the Windows account broker or Company Portal on macOS.